Running Claude in Amazon Bedrock gives Thomson Reuters continuity of services, according to CTO Joel Hron in Anthropic's case study. He said the engineering teams "can leverage data easily and use existing AWS playbooks." On security and governance, he said the arrangement allows Thomson Reuters to be more transparent with customers about how it is controlling AI. Hron described Thomson Reuters as a very close partner of AWS.